**Q: The stack is stopped and our Claude Enterprise MCP tunnel is archived. Why is there still a step about deleting credentials?**

The credentials are still stored on your clusters and hosts, and they include the tunnel's certificate authority (CA). Deleting them keeps a new install from using that CA again.

This is the fourth and final removal step, and it applies to every install, each handled with its own cluster context, name, and directory. On Helm, the credentials are Kubernetes Secrets. On Docker Compose, they go away when you delete the install's `data/` directory.

Backups need cleanup as well. When no install uses the CA any longer, delete any backup you made of these credentials.